Starting a Claude Managed Agents session calls for an environment, since `sessions.create` takes an `environment_id`. For that reason an environment, described in `environment.yaml`, is the single resource required by Anthropic's TypeScript MCP server quickstart (`mcp-server-typescript` in claude-quickstarts). Agents come from elsewhere: the Console, the `ant` CLI, or the `./agents/setup.sh` script of a sibling quickstart like `../slack` or `../chat-sdk`. The server operates only on agents already present in the workspace and makes none of its own.